**Linear plugin: bugs, features, statuses and backlog**

The Linear plugin gives Claude Code users direct access to several routine tasks in the Linear issue tracker. With it, a user can file a bug, track a feature request, update the status of a project, and query the Linear issue backlog. Each of these is done directly from Claude Code, as the plugin's listing in the Claude plugin marketplace describes.